**Are there Claude artifacts that just can't get an open link? I assumed anything could.**

Not every artifact qualifies. Two kinds can't use "Anyone with the link," the setting that lets anybody holding the link open a Claude artifact, including people outside your organization:

- Artifacts that connect to other websites.
- Artifacts with an uploaded file that's still being checked or that didn't pass the check.

Inviting people by email (beta) isn't a way around this, because the same two kinds of artifact can't be shared by email invitation either. If yours contains an uploaded file or connects to another website, look there for the cause.